"29-day retention; async storage required" is the explanation that Claude Platform attaches to one feature's zero data retention (ZDR) status. The second half gives the cause: work that is submitted now and collected later has to be stored by the server in the meantime. The first half gives the duration, up to 29 days counted from creation of the batch. Together they explain why batch processing, implemented by the Message Batches API for asynchronous Messages requests, is not eligible for ZDR.